**LLM gateway path versus direct connection in Claude for Microsoft 365**

The LLM gateway path sends every request from the Claude Office add-in to the organization's gateway, and the gateway forwards it to the configured provider. A direct connection, meaning Bedrock direct, Vertex AI direct, or Foundry direct, works differently. There the add-in reads the configuration that the admin provisioned, authenticates with the identity provider, and calls the model provider itself, with no intermediary gateway. The details of the direct flow differ by provider.